There's no release name to type when you run containers on a plain server, a developer at an escape-room franchise points out. So how does a second connection between Claude and the booking tools get its own identity? His teammate has the same question for the cluster that Argo CD manages.

For an added MCP tunnel stack install in Claude Enterprise, pick a name such as `mcp-tunnel-3`, because reusing an existing install's `mcp-tunnel` name can replace the running stack. Where the name goes depends on the tool:

- **Docker Compose:** on the deployment directory, the one that holds `docker-compose.yaml`. Compose names a project after its directory.
- **Argo CD:** on the Application and on its namespace.

From then on, substitute the new name for `mcp-tunnel` in each step and command, during setup and later. Do that only for the new install.